To look up one particular spend limit increase request through the Claude API, send an HTTP `GET` to the request's own path under `/v1/organizations/`, with its ID as the last path segment:

```
GET /v1/organizations/spend_limit_increase_requests/{spend_limit_increase_request_id}
```

That route returns a single request, the one matching the ID you supplied. The operation is named Get Spend Limit Increase Request, and it belongs to the Claude API's beta organization endpoints.